`$client->beta->agents` gives access to the beta Managed Agents API for agents in the Anthropic PHP SDK. Here `$client` is the SDK client, and PHP's arrow operator leads through `beta` to `agents`. The params that go with Managed Agents in this SDK are named `BetaManagedAgents*`, with the asterisk standing for the remainder of each name.

```php
$client->beta->agents
```